Same type, same module, different name: that describes one breaking change among the beta types of the `anthropic` Python SDK 1.x. A file that still mentions `BetaBase64PDFBlockParam` stops working after the upgrade from 0.x. Editing the import alone is incomplete, since each later reference in the file needs the new spelling as well, which is `BetaRequestDocumentBlockParam`.

```python
from anthropic.types.beta import BetaRequestDocumentBlockParam
```